### My extra parameter landed in the body, but it belongs in the URL

**Question:** So I tried `option.WithJSONSet()` to pass an undocumented parameter with the Anthropic Go SDK, thinking it handled any kind of extra. Turns out I need it after the `?` in the URL. What should I be using?

**Answer:** Use `option.WithQuery()`. That's the request option for an undocumented parameter that belongs in the query string, whereas `option.WithJSONSet()` writes to a JSON request body. Choose between them by where the parameter has to travel.

Both come from the SDK's `option` package, imported as `github.com/anthropics/anthropic-sdk-go/v2/option`. Functions in that package return a `RequestOption`, which you can supply either when creating the client with `anthropic.NewClient` or on an individual request.